Lucía maintains an automated agent that works for long stretches. Much of her code exists only to shorten its history, summarizing old steps and deleting tool results so that everything fits. She would like to know whether that machinery is still necessary.

According to Anthropic, the 1M-token context window, generally available for Claude Opus 4.6 and Claude Sonnet 4.6, lets users load the full trace of a long-running agent and use it directly. That trace covers tool calls, observations, and intermediate reasoning. Anthropic gave two other examples of what can be loaded: an entire codebase and thousands of pages of contracts.

Anthropic said the engineering work, lossy summarization, and context clearing that long-context work previously required are no longer needed, and that the full conversation stays intact. On that claim, Lucía can pass the whole trace when it fits within a million tokens.